**Zoom images and screenshots under `computer_toolset_20260801` size rules**

`computer_toolset_20260801`, Claude's computer use toolset, applies the model's image limits to both kinds of picture an application returns: full screenshots and zoom images. One that exceeds the limits is rejected, and the API does not downscale it. Resizing therefore happens in application code, before the image goes into a `tool_result`. Shrinking a screenshot also changes the pixel space that Claude's coordinates refer to, so the application keeps its scale factor and maps each coordinate back to the screen, as in this Python fragment:

```python
screen_x = x / scale
screen_y = y / scale
```